After creating or modifying the Excel file, the dcf-model skill in Anthropic's anthropics/financial-services repository makes a recalculation step mandatory. It tells Claude to recalculate all formulas with `recalc.py`, a script from the `xlsx` skill, passing the file path and a timeout in seconds:

```bash
python recalc.py [path_to_excel_file] [timeout_seconds]
```

Claude is then to fix all errors and run the script again until its status is "success" before delivering the discounted cash flow (DCF) model.